Off-by-one errors can appear when one routine processes every Claude API citation as though all positions started at the same number. The opening character of a plain text document is 0, and the opening block of a custom content document is also 0. The opening page of a PDF, however, is 1. Code that reads citation locations should therefore check the format first: characters and blocks are 0-indexed, and PDF page numbers are 1-indexed.